A webinar attendee, as described in the Zoom plugin's Meeting SDK webinars reference, is a role with restricted capabilities. Attendees can view video, listen to audio, ask questions through Q&A and raise a hand. They can also send chat to panelists or to everyone, provided chat is enabled. Two actions are closed to them: sending video, and unmuting themselves, which requires that they be promoted.